**Q: If my meeting notes mention a client's medical condition, I take it the follow-up task from the estate brief won't spell it out. Have I got that right?**

You have. Under the estate-and-tax-brief skill in Anthropic's Claude for Financial Advisors plugin, a CRM follow-up task carries only what the follow-up needs. Claude is told to name a sensitive detail, such as a health matter, by its category instead of describing it. This sits within a broader rule in the same skill: estate, beneficiary and meeting-note data are treated as confidential, and Claude includes only what the review needs. You also see the full list of draft tasks before any of them is created in the CRM.